**WSL2: can Claude Code open my Windows Chrome for login, so I don't copy the URL by hand?**

Yes. If no browser opened during login on WSL2, set the `BROWSER` environment variable to the path of your Windows browser, then start Claude Code. For Chrome, that looks like this:

```bash
export BROWSER="/mnt/c/Program Files/Google/Chrome/Application/chrome.exe"
claude
```

For a different Windows browser, use that browser's path as the value. The next time Claude Code needs a login, it can open that browser.

The variable is optional. Without it, you can still press `c` at the login prompt to copy the URL, sign in through a local browser, and paste the code it shows at the prompt that begins `Paste code here`.